**The `tools` array as one cached prefix**

The `tools` array of a Claude Messages API request is cached as a single prefix that runs from the first definition through the tool carrying `cache_control`. Marking the final tool therefore covers the entire array.

```json
"tools": [
  {
    "name": "get_weather",
    "description": "Get the current weather in a given location",
    "input_schema": {
      "type": "object",
      "properties": { "location": { "type": "string" } },
      "required": ["location"]
    }
  },
  {
    "name": "get_time",
    "description": "Get the current time in a given time zone",
    "input_schema": {
      "type": "object",
      "properties": { "timezone": { "type": "string" } },
      "required": ["timezone"]
    },
    "cache_control": { "type": "ephemeral" }
  }
]
```

Here `get_weather` has no marker and is cached together with `get_time`.